**Q: Claude Cowork's first draft of my Voice of Customer brief doesn't look or sound like ours, and I never know which parts to double-check. Any quick fixes?**

There is one for each problem. For format and tone, drop an example you like into the working folder, the folder Claude reads from, and Claude matches its structure and voice. For reviewing, add this to your prompt:

```
flag anything you're not confident about
```

With that instruction, Claude marks its uncertain points, so you know where to look first when you go through the draft.